**Test sign-in and single sign-on checks in Claude for Government**

The Test sign-in button was added in release 2026.09.16.1 to the Single sign-on settings on the tenant portal's Identity and access page. With it, a tenant admin can check their own sign-in through their identity provider. That release also added a check, run when OIDC single sign-on is saved, of the Issuer against what the identity provider publishes. The earlier release 2026.09.15.1 added more checks of the identity provider's signing certificate when SAML single sign-on is saved.